Imagine an RSA key called `claude-key` already in use for Claude's customer-managed encryption keys (CMEK) in Azure Key Vault. Creating an AES key under the same name would add a version to `claude-key`, which you shouldn't do: there is currently no supported move from an existing key to AES. To get a separate key, pick a name unused in that vault when you run `az keyvault key create`.